The federation rule that matches a Workload Identity Federation exchange on Claude Platform settles two properties of the minted token. It determines the service account that the token acts as, and it grants the OAuth scope that `POST /v1/oauth/token` reports in the response's `scope` field. A caller may send `service_account_id` in the request or set `ANTHROPIC_SERVICE_ACCOUNT_ID` for the Anthropic SDK, but both are optional and neither selects another account. Any value supplied must be the `svac_...` ID of the rule's own target service account.